**Q: Where do sample inputs go in a Claude tool definition? Inside the schema?**

They go beside it. In the Claude API, `input_examples` is an array of example input objects at the same level as `name`, `description` and `input_schema`:

```json
{
  "name": "get_weather",
  "description": "Get the current weather for a location",
  "input_schema": {
    "type": "object",
    "properties": {"location": {"type": "string"}, "unit": {"type": "string", "enum": ["celsius", "fahrenheit"]}},
    "required": ["location"]
  },
  "input_examples": [{"location": "San Francisco, CA", "unit": "fahrenheit"}, {"location": "New York, NY"}]
}
```

Here `location` is required and `unit` is optional. The first example includes `unit` and the second omits it, so Claude sees both valid forms of the call. Each object must conform to `input_schema`. No beta header is needed for the field.